**Q: I'm new to building with Claude. Do I call the Messages API, or use this "Managed Agents" thing?**

Anthropic offers both, and the choice depends on how much of the agent machinery you want to own. The Messages API gives you direct model prompting access. It fits projects where you write a custom agent loop and want fine-grained control over it. Claude Managed Agents, currently in beta, is a pre-built, configurable agent harness (the loop and tooling around the model) that runs in managed infrastructure. It is best for long-running tasks and asynchronous work.

As a quick test: if you want to design the loop yourself, choose the Messages API. If you want to hand off a lengthy job and let it run, choose Claude Managed Agents.